A developer building an essay-grading service runs an agent in Claude Managed Agents (beta). The agent's script tries to ask Claude a follow-up question from inside its cloud sandbox, the Linux container where its code runs, and the request cannot get out.

The environment, which holds the sandbox configuration, uses `limited` networking. Code in such a sandbox can call the Claude API only if the `allowed_hosts` list lets it reach `api.anthropic.com`:

```json
{
  "type": "limited",
  "allowed_hosts": ["api.anthropic.com"]
}
```

Reaching the host does not make every call succeed. The API rejects some calls from a `limited` sandbox, depending on what the call does and which organization owns its key. It rejects fewer of them before December 14, 2026, so a test before that date may not show every rejection. The agent itself should not be given a Claude API key or access token in any environment.